**A pairing session: getting a first Developer API key with the organization user role**

Ilse joined a Claude Platform organization with the organization user role. She wants a Developer API key, the secret sent with each Claude API request, for a command-line tool on her laptop. Her teammate Kofi sits with her at the Claude Console.

**Kofi:** Does anyone else run this tool?

**Ilse:** No, only me.

**Kofi:** A personal key fits, then. You get one by setting **Linked account** to yourself. In general a personal key works either in one workspace or in all the workspaces where your role permits API use.

**Ilse:** Can a plain organization user create one?

**Kofi:** Through a workspace role, yes. Workspace Developer, Workspace Limited Developer and Workspace Admin can each create a personal key scoped to their workspace. Those roles can make legacy workspace keys there too. Organization admins have Workspace Admin in every workspace, and organization developers can make personal keys for workspaces they belong to.

**Ilse:** I'm a Workspace Limited Developer in Research. I clicked **Create key** on the API keys page, and it's showing me other ways to connect.

**Kofi:** Click **Somewhere else**, and then set **Scope** to Research.

**Ilse:** It wants an expiration. I'll pick something now and extend it later.

**Kofi:** That isn't possible, because the expiration is locked once the key exists. The presets are 3 hours, 1 day, 7 days and 30 days, or you can enter a custom date and time. If the organization has a maximum expiration policy, they all stay within it.

**Ilse:** I'll take 30 days. What if **Create key** had been disabled?

**Kofi:** You'd go to an organization admin, as you would if the button were missing or permission were denied. Admins can change your role, change the key creation settings, or create a service account key for the workload.